**Reporting a refusal or an abandoned MCP request on Amazon Bedrock**

A person who is shown an MCP server's request to act (an elicitation) may refuse it or walk away. The Claude Managed Agents beta on Amazon Bedrock has a separate answer for each outcome: refusal is reported as `decline`, and leaving with no choice made is reported as `cancel`. In both cases the paused tool call finishes with an error result. The third possible value is `accept`. All three go in `response.type` of a `user.mcp_elicitation_response` event, which replies to the `agent.mcp_elicitation` event that carried the request.